**Q: A teammate published a Claude Code plugin in their own marketplace. Do I really have to add the marketplace first and then install, as two separate steps?**

No. Claude Code can do both at once. A marketplace is a catalog of plugins that Claude Code must know about before installing from it, and the `--marketplace` flag on the install command names its source so it gets added along the way. The flag works with `/plugin install` in a session and with `claude plugin install` in your shell.

The source accepts the same forms as `/plugin marketplace add`, such as GitHub `owner/repo`, a git URL, or a local path. Write the plugin name alone, with no `@marketplace` suffix:

```text
/plugin install deploy-helper --marketplace your-org/plugins
```

The session form needs v2.1.275 or later, and the shell form needs v2.1.292 or later.